**Giving a review and its findings ids that later runs can cite**

For a later run to prove it remembers an earlier review, each reported problem needs an identifier it can name. The Claude Cookbook scheduled repository reviewer, written with the Python Claude Agent SDK, therefore makes every finding carry three mandatory strings: `id`, `file` and `summary`. The review as a whole has its own `review_id`, and its `verdict` comes from a closed set of two values:

```python
from enum import StrEnum

class Verdict(StrEnum):
    OK = "ok"
    CONCERNS = "concerns"
```

`review_id`, `verdict` and the `findings` array are the three required fields of the object called `FIRST_REVIEW_SCHEMA`.